**claude-automation-recommender: Notification hooks for multitasking**

The claude-automation-recommender skill, in the claude-code-setup plugin, has a quick reference row that depends on how the user works rather than on project files. When the user has a multitasking workflow, it recommends "Notification hooks for alerts". Notification hooks run when Claude Code sends notifications, and matchers filter them by type. For permission requests, the skill suggests playing a sound, sending a desktop notification or logging the request, so that prompts are not missed while multitasking.